**Questions from Slack channel members about Claude Tag access**

*I can see our connectors on the channel's Configure page. Why can't I add one?*
A connector is Claude's own credential for a tool. The option to add one on that page is shown only to people who can manage Claude's setup for the channel or for the whole organization. Channel managers have that ability for the channels assigned to them, and other members can only view the connectors.

*How does Claude get access to our GitHub repositories?*
An admin uses the Claude GitHub App, not a custom connector credential. In an Anthropic-hosted environment, a separate GitHub proxy carries GitHub API requests and git operations, and domain entries, connectors and the environment's network setting don't govern them. That proxy holds Claude to the repositories granted to the channel, although git may still manage to clone public repositories that weren't granted.

*What should we ask for if Claude needs a public API?*
Ask an admin for a domain entry, which allowlists one hostname with no credential. It can be added to a bundle, a named set of access, from the **Bundles** tab under **Claude's access** in **Organization settings > Claude Tag**: under **What's in it**, click **Add** and choose **Domain**. For one workspace or channel, the admin opens its page from the **Channels** tab, clicks **Add** under **Claude's access**, and selects **Domain**. A channel with several bundles gets the entries of all of them.

*Will that entry also let Claude open the site with its fetch tool?*
Not in an Anthropic-hosted environment. Pages opened with the built-in fetch tool follow the network access setting of the channel's environment. Domain entries and connectors apply to requests passing through Agent Proxy, which sits at the network boundary.